Asking about a discussion that already happened in a Slack channel does not require pasting that discussion into the question when Claude is a member of the channel. Claude reads the channel ahead of replying, so earlier posts are available to inform its answer. This behavior belongs to Claude Tag, the setup in which Claude joins a team's Slack workspace.